Without an escalation chain in the practice profile, the `/use-case-triage` skill of Anthropic's AI Governance plugin still flags items worth escalating but does not route them to any particular person. That example shows the kind of explanation a user should get when asking to remove a setting. The section itself is kept and marked `[Not configured]`, under a never-delete guardrail given to Claude in the claude-for-legal skill `/ai-governance-legal:customize`.